**Same Zoom event handled more than once**

An integration that processes one Zoom webhook event several times may be seeing retried deliveries after timeouts. Replying quickly is one remedy, with the acknowledgment sent first and the real processing queued for afterward. The Zoom plugin, a partner-built Claude plugin in Anthropic's knowledge-work-plugins repository, phrases this in its webhooks Common Issues guide as "Respond fast (acknowledge ASAP, then enqueue work)." It lists the step under the heading "Timeouts / Retries / Duplicate Events".